An IT administrator at a marketing agency is drawing up a shortlist of Claude models whose text and files both carry machine-detectable labels, whether staff work with Anthropic directly or through a cloud provider. These models qualify on all three counts:

- Claude Fable 5.2, Fable 5.1 and Fable 5
- Claude Mythos 5.2, Mythos 5.1 and Mythos 5
- Claude Opus 5.5, Opus 5, Opus 4.8 and Opus 4.7
- Claude Sonnet 5.5 and Sonnet 5
- Claude Haiku 5.5

Each supports imperceptible text watermarks on first-party surfaces, text watermarks in cloud partner output (AWS, Google Cloud, Microsoft Foundry), and Content Credentials (C2PA), the signed provenance metadata attached to files. Content Credentials still apply only on platforms that offer Claude's file generation features.